`Remote Control did not start: "Choose [1/2] (default: 1):" got no answer.` appears in Claude Code when `claude remote-control`, the command that starts the Remote Control server, asks its first-run question about spawn mode and receives no reply. There are two ways out. Run `claude remote-control` again and choose a spawn mode at the prompt, or name the mode on the command line so that the question is skipped:

```text
claude remote-control --spawn=same-dir
claude remote-control --spawn=worktree
```